Kofi, a platform engineer at a publishing house, has written one-off glue code to connect Claude to the company's manuscript tracker. A colleague suggested using an open standard instead, and Kofi wants to learn both sides of the connection: the part that offers capabilities and the part that uses them.

The standard is the Model Context Protocol (MCP), and the Claude Academy course "Claude with Google Cloud's Vertex AI" includes a "Model Context Protocol" module. After introducing MCP, it covers MCP clients, project setup, defining tools with MCP and the server inspector. It continues with implementing a client, defining resources and accessing resources. The last topics are defining prompts and using prompts in the client.

An MCP review lesson and a quiz finish the module, which Kofi will find seventh in the course.